To publish a season recap, an amateur football league's site has Claude pull the roster of each team and then the statistics for every player. Claude requests them one at a time. The developer has started hand-writing "combo" tools for each recap style, and the list keeps growing.

Programmatic tool calling (PTC) on the Claude API lets Claude do that combining itself. Claude writes a script in which the roster and statistics tools are invoked as functions, so many calls are composed into one piece of code. Standard tool use would spend a round trip on each call, with every result passing through Claude's context before the next request.

The script runs in the code execution container, the Anthropic-hosted sandbox. It can loop over teams and players, and Claude receives only what the script finally outputs.